**`systemMessage` from a Claude Code PreModelSwitch hook**

`systemMessage` is a JSON output field whose text Claude Code shows to the user. When a PreModelSwitch hook returns it, the message is displayed whatever the decision on the model switch turns out to be. PreModelSwitch runs before a requested switch and requires Claude Code v2.1.251 or later. A hook that only reports the cost of switching can therefore return this object, with its report in place of the dots, and exit 0:

```json
{"systemMessage": "..."}
```